A study intervention, in the NIH/FDA protocol template of Anthropic's Clinical Trial Protocol skill, may be a drug (including a biological product), an imaging intervention, or a device subject to regulation under the Federal Food, Drug, and Cosmetic Act that is intended for administration to humans or use in humans. The definition, given in Section 6 of the template, covers products that have been approved by the Food and Drug Administration (FDA) as well as those not yet approved.